**What does `tool_use ids were found without tool_result blocks immediately after` mean? I did send results!**

*First project with tools on the Claude API. My reply message opens with a short note, followed by the result.*

This error has two causes, and your opening note triggers one of them. A `tool_use` block is Claude's request to run a tool, and a `tool_result` block is your answer to it. The request fails when a `tool_result` is missing for some `tool_use` IDs, or when `tool_result` isn't the first content block in the user message.

Put the `tool_result` blocks before any text. Also count them: return one `tool_result` for every `tool_use` block in the assistant response, so three calls require three results.